**When blocking starts in Claude's add-ins**

Claude's add-ins for Word, Excel, PowerPoint, and Outlook begin applying sensitivity label blocking after people close and reopen them. Sensitivity label blocking is a public beta on Enterprise plans, announced by Anthropic on November 18, 2026, in which an organization picks Microsoft Purview sensitivity labels and Claude won't read Microsoft 365 files and email carrying them, on a best-effort basis. Turning the setting on doesn't by itself start the block in an add-in that is already open.